**Questions and answers: "Tool, skill, or subagent? Decomposing an agent that outgrew its prompt"**

*Which event does this session belong to?*
It is one of the sessions of Code w/ Claude 2026.

*What problem does it take up?*
The title refers to an agent that has outgrown its prompt. The session asks where an agent's logic should go, and it names three options: a tool, a skill, or a subagent.

*How is the material taught?*
The session's description promises a hands-on format. In its words, "You'll learn the decision framework by doing."

*What do participants work on?*
They inherit a 402-line inventory agent, which serves as the agent to be decomposed, or split into parts.

*On what platform does the decomposition happen?*
The description says the inventory agent is decomposed live on Claude Managed Agents.

*How do participants see the effect of their changes?*
They run evals, short for evaluations, after every change. The description gives the purpose as seeing "what flips."

*In what order does the exercise go?*
As described, participants first inherit the 402-line inventory agent, then decompose it live on Claude Managed Agents, running evals each time they change something.